**Reviewing a pull request that bumps our tool type to `web_search_20260209`. What actually changes?**

That version of Claude's web search tool introduced dynamic filtering. Claude writes and runs code that filters search results before they enter the context window, which reduces token use on search-heavy requests. The older `web_search_20250305` loads every result.

Check two things before approving. The first is the model: dynamic filtering works with Claude 4.6 and later models and with Claude Mythos Preview. The second is a change in eligibility that comes with the feature. Because they use dynamic filtering, `web_search_20260209` and later versions are by default not eligible for Legacy ZDR, EFS ZDR or HIPAA readiness, where ZDR stands for Zero Data Retention. Setting `"allowed_callers": ["direct"]` on the tool turns dynamic filtering off.